**Upgrading mid-flight: we have open conversations on `claude-fable-5`. Must they finish there, or can they continue on Claude Fable 5.2?**

They can continue on the new model. Claude Fable 5.2 reads Claude Fable 5's thinking blocks, so a conversation that moves from `claude-fable-5` onto `claude-fable-5-2` keeps its earlier reasoning.

Compatibility runs one way only, which matters for your rollback plan. Claude Fable 5 can't read Claude Fable 5.2's thinking blocks. If you send a conversation back to `claude-fable-5`, the API drops the blocks that Claude Fable 5.2 produced. That request succeeds and the dropped input tokens aren't billed, but Claude Fable 5 proceeds without that reasoning.